**Circleback plugin for Claude Code: it talks to a hosted server and authenticates with OAuth, right?**

Correct on both counts. The Circleback plugin connects to Circleback's own hosted MCP server, the service through which Claude Code gets access to your Circleback data. The connection uses OAuth authentication. The plugin's listing in the Claude plugin marketplace calls this "secure OAuth authentication," and the word "secure" is the listing's own description. Once that connection is in place, you can ask Claude questions about your meetings, emails and calendar events.